`user_profile_id` binds a new external key to a user profile in the Claude API endpoint `POST /v1/organizations/external_keys`. A user profile represents one of your customers, so a customer's key should be bound to that customer's profile. Once bound, the key can only be attached to a Workspace that has the same user profile, and the binding cannot be changed later.

```json
{
  "provider_config": {
    "kms_arn": "arn:aws:kms:us-east-1:111122223333:key/abcd1234-5678-90ab-cdef-000011112222",
    "type": "aws"
  },
  "user_profile_id": "uprof_01SDCCSbTxrXDpWc1phhtcfK"
}
```